Rafael runs a climbing gym and subscribed to Claude Ultra through Claude for Android. He wants a script that writes weekly route descriptions with the Claude API, and he suspects that a plan bought on a phone doesn't qualify for the included API credits.

It does qualify. Eligible plans purchased through Claude for Android or Claude for iOS get the credits, but the claim is made on claude.ai in a web browser. As an Ultra subscriber, Rafael opens **Settings > Billing**, the same path that Max subscribers use. A Team plan uses **Organization settings > Billing** instead.

In the **API credits** section, he selects the Claude Console organization that should receive the credits. The act of linking accepts the program terms, which are published at https://www.anthropic.com/legal/credit-terms. He should pick the organization where the script will run, since he can't change the link himself later.